Restoring `~/.claude.json` from an earlier copy works only while those copies exist, and Claude Code keeps them in `~/.claude/backups/`. Task lists, even ones you are still working from, vanish if you delete `~/.claude/tasks/`. Restoring a checkpoint in a past session relies on a third directory, which may also hold `.env` copies from git worktrees that were removed. Both of those are gone once you delete `~/.claude/file-history/`.